Lena runs a small ceramics shop online and asks Claude to write product blurbs. She has described her format in three paragraphs of instructions, yet one blurb arrives as bullets, the next as a long story, and "keep it warm" sometimes turns into talk about kiln temperatures.

Adding examples to the prompt addresses this. A reference answer in the evaluation set of the Claude Cookbook's Retrieval Augmented Generation guide (published July 2, 2024) listed three benefits of including examples when prompting Claude: they reduce misinterpretation of instructions, they enforce consistent structure and style, and they guide Claude toward the desired output. The guidance is general prompting advice from that date, and the guide's recorded run used Claude 3 Haiku and Claude 3.5 Sonnet.

Lena can paste blurbs she already likes into the prompt beside her instructions, so the layout and tone are shown as well as described.